**When to escalate a linked billing 403 to Anthropic**

Sometimes nothing on your side explains a refusal: the customer's status reads **Linked**, the Claude API request is correct, and the response is still a `403`. The reason may be visible to Anthropic alone. Take the request ID from one refused request and pass it to Anthropic support. If your organization has an Anthropic account team, the ID can go to them instead. In Claude Platform linked billing, a beta feature for billing customers' Claude organizations, this escalation answers the fourth and last cause of `user_profile_not_billable`.